**Moving a conversation between models**

A contract drafting tool starts conversations on `claude-sonnet-5-5` and hands harder ones to `claude-opus-5-5`. Its developer wrote a filter that strips the reasoning out of the history before each handoff, worried about paying for content the second model might not understand.

The filter is unnecessary. Thinking blocks, the response parts that come from Claude's work before it answers, can be sent to another model or platform. Send them unchanged. If the receiving model can't read a block, the API drops that block and doesn't bill it.

The developer can remove the filter and pass the history along as it was received. The same advice applies when a conversation moves to another platform. Whether the earlier reasoning is kept depends on the particular switch, but an unreadable block adds no charge.